**Which Sign in with Claude apps can go live without waiting for Anthropic's review?**

There are two kinds. The first is an app limited to members of your own Claude Console organization. On the **Settings** tab, select your organization under **Who can link** and save. The status reads **Active**, but nobody outside the organization can sign in. Opening the app to other people later can stop members from signing in until Anthropic approves it.

The second is an app whose organization has invoiced billing, meaning Anthropic invoices it. That app is live as soon as you publish it. Sign in with Claude is in beta and might not be suitable for production use.